**Locking down a server that sits on publicly numbered addresses**

Amara, a security engineer at a university, is reviewing a Claude Code sign-in server that lives on the campus's own public IPv4 block, behind a load balancer. She wants only campus machines to reach it.

The server is a Claude apps gateway, and developer machines accept it through the `gatewayInternalNetworks` managed setting (Claude Code v2.1.268 or later). That setting doesn't make internet exposure safe, since a trusted gateway can push settings that run commands on developer machines. Amara does three things:

1. She makes the gateway unreachable from outside with firewall or load balancer rules.
2. She sets the gateway's `access_control.allow_cidrs` to the same blocks declared in `gatewayInternalNetworks`.
3. If the load balancer or ingress belongs in `listen.trusted_proxies`, she lists it there too.

Without the third step, the gateway matches `allow_cidrs` against the frontend's own address rather than the developer's.